**The domain capture flow in Claude Enterprise**

Enabling domain capture, the irreversible Claude Enterprise setting that disallows non-Enterprise accounts on a verified domain, takes the admin through a flow showing the impact of the migration. The flow includes a preview of every account that will be affected, exportable as a CSV. It indicates which accounts are in the organization's identity provider (IdP) and which are not, and it warns about potential issues. As soon as the admin confirms, all affected accounts are notified in two ways: by email and by an in-product banner.